After hand-editing a configuration file late at night, a freelance mobile developer named Sam finds that Claude Code reports an error in it. He suspects a stray comma somewhere in two hundred lines, and his usual remedy is to paste the whole thing into a separate validator.

Claude Code 2.1.326 (November 16, 2026) improved the error for a settings file or `.mcp.json` file with broken JSON: it began giving the line and column. Sam can open the file at that position and look for the mistake there.

The same release also changed the `/doctor` command, which started sharing findings as it works instead of staying silent until the full report. If Sam runs it in a session, he can read findings as they arrive:

```text
/doctor
```

Running `claude --version` confirms which version he has installed.